**From receipt photos to PDF invoices**

Priya maintains a Python expense app that already sends photos of receipts to Claude through the Claude API. Users now want to upload invoices saved as PDFs, and she has blocked out a week to write a second pipeline for them.

She will need far less than that, because sending a PDF to Claude works much like sending an image. The code is nearly identical: read the file as bytes, base64-encode it, and put it in a content block inside a user message beside a text instruction. What differs functionally is how the file type is specified. The block's `"type"` becomes `"document"` where an image uses `"image"`, and the `"media_type"` becomes `"application/pdf"` where a PNG uses `"image/png"`.

```python
{
    "type": "document",
    "source": {
        "type": "base64",
        "media_type": "application/pdf",
        "data": file_bytes,  # base64 string of the invoice PDF
    },
}
```